An owner who wants Claude working with the files and tools a business already uses begins by installing a plugin in the Claude Cowork desktop app. Next comes onboarding, started in plain words with "help me get set up" or with the `/smb-onboard` command. After that, the owner connects existing tools and chooses a first task. These are the steps Anthropic gives for getting started with Claude for Small Business.